The Gem MCP, the tool set of the Gem recruiting plugin in the Claude marketplace, has six tools whose names contain "sequence":

```
get_sequence
get_sequence_tokens
save_sequence
archive_sequence
edit_sequence_enrollment
edit_sequence_stages
```

Two start with `get_`, two start with `edit_`, one saves and one archives. Together they account for a quarter of the 24 tools that Gem's listing shows for use in Claude.